"Zero operator access" means, for Claude in Amazon Bedrock, that Anthropic personnel have no access to the inference infrastructure. AWS manages that infrastructure, which serves Claude on the `bedrock-mantle` endpoint. The practical result for developers is that a sensitive application can be built entirely inside the AWS security boundary. The request format stays familiar, since the endpoint uses the same Messages API shape as the Claude API.